Step one of a C# tool at a sports-league scheduling company records the team's Google Cloud bucket with Anthropic, and it needed no special header code. Step two points a workspace at that bucket, and the developer plans to write it the same way.

The two steps differ. Both belong to customer-owned storage in Enterprise Frontier Safeguards (EFS), a beta feature that keeps Sealed Safety Data in the customer's bucket. Step one is an External Storage request (an External Storage is Anthropic's record of the bucket), and the Anthropic C# SDK adds `anthropic-beta: efs-2026-10-01` to those automatically. Step two is a workspace request that sets `inference_data_privacy`, and the SDK does not add the beta header there.

For attaching the bucket, and later for detaching it, he passes `efs-2026-10-01` to the SDK himself. The other Anthropic SDKs behave the same way.